**Questions developers ask about refusal fallback on the Claude API**

*Fallback* means passing a refused request to a different model.

**I use Claude Fable 5. Does the fallback have to run on the server?**
No. For Claude Fable 5, detecting a refused request and falling back to another model can happen on the server or in the SDK. The Claude cookbook has a guide on this, titled "Classifier fallback and billing for Claude Fable 5".

**Can I write the retry logic myself?**
Yes. Your own code detects the refusal and sends the request to a second model. In this client-side pattern the conversation then stays on the second model rather than returning to the first.

**With server-side fallback, is the model I requested always the one that replied?**
Not always. A different model can take over in the middle of a streamed response, so the requested model and the answering model may be different. Logs or labels that record only the requested model can be wrong for such a response.

**My retry carried a fallback credit token and the API rejected it. Is the request lost?**
There is a recovery pattern for this case. The Claude API can reject a credit token on a retry, and the response to that is to step down through simpler retries.

**Is there anything to watch for while stepping down?**
Server tools. The simpler retries must be arranged so that server tools do not run twice. If the request involves server tools, check each step of your retry sequence against that requirement before you ship it.